**Zoom Meeting SDK, iOS: how does my app find out when breakout rooms start or end?**

Implement the `MobileRTCMeetingServiceDelegate` protocol and its method `onMeetingBreakoutRoomStatusChanged:`. That is the pattern given in the breakout rooms reference of the partner-built Zoom plugin in anthropics/knowledge-work-plugins. The method receives a `MobileRTCBreakoutRoomStatus` value, and the reference handles three cases: `MobileRTCBreakoutRoomStatusNotStarted`, `MobileRTCBreakoutRoomStatusStarted` and `MobileRTCBreakoutRoomStatusClosed`.

```objc
@interface MyDelegate : NSObject <MobileRTCMeetingServiceDelegate>
@end

@implementation MyDelegate

- (void)onMeetingBreakoutRoomStatusChanged:(MobileRTCBreakoutRoomStatus)status {
    switch (status) {
        case MobileRTCBreakoutRoomStatusNotStarted:
            NSLog(@"Breakout rooms not started");
            break;
        case MobileRTCBreakoutRoomStatusStarted:
            NSLog(@"Breakout rooms started");
            break;
        case MobileRTCBreakoutRoomStatusClosed:
            NSLog(@"Breakout rooms closed");
            break;
    }
}

@end
```